# Decision guide: three ways to give Claude a Google Drive file

With the Google Drive connector, a file can reach Claude in three ways. The right one depends on whether you know which file you need, how many chats need it, and whether it is still being edited.

**Let Claude find it** when you aren't sure which file holds the answer. Turn the connector on in the conversation and ask. Claude can search Drive, list your recent files, look up a file's details and sharing, and read the content. What it receives from a very large file can be incomplete, whatever the type.

**Attach it to a chat** when you know the file and one conversation needs it. The picker lists your Google Docs, Sheets, and Slides. Claude works from a copy made at the moment you pick the file, so later edits in Drive are absent from that copy. For the newer version, add the file again in a later message, or ask Claude to read it from Drive while the connector is on in that conversation.

**Add it to a project's knowledge** when many chats need the same file. Every chat in the project can use it, and its content refreshes from Drive periodically when you open the project. This route requires a private project. In any other project, the **Drive** option is dimmed and reads **Only accessible from private projects**. In a private project, select **Add** or **+** in the **Files** or **Context** section, choose **Drive**, and then search, paste the file's Google Drive URL, or select it from the list.

| Situation | Choice |
| - | - |
| File not yet identified | Ask Claude to search |
| One conversation | Attach to the chat |
| Every chat in a private project | Add to project knowledge |